A company whose developers sign in to Claude Code with claude.ai accounts on a Team or Enterprise plan can configure settings for the organization through server-managed settings; Pro, Max, and Ultra plans do not include them. If those developers instead run Claude Code through Microsoft Foundry, Amazon Bedrock, Claude Platform on AWS, or either Google Cloud offering (Anthropic managed or Google managed), the feature is unavailable. The managed settings file is a separate feature that works on every provider.